Running a command such as `npm test` with `windows.backend: 'mxc'` in the Anthropic Sandbox Runtime (srt) cannot go through `wrapWithSandboxArgv()`. That function throws under the experimental MXC backend, because there the SDK launches the process. The caller instead receives a process object, pipes its `stdout` and `stderr`, reads `exitCode` and `timedOut` from `wait()`, and calls `dispose()`. To stop the command along with all it started, the caller uses `kill()`. The method that returns this object is `SandboxManager.spawnSandboxed()`.

```typescript
const proc = await SandboxManager.spawnSandboxed('npm test', { cwd })
proc.stdout?.pipe(process.stdout)
proc.stderr?.pipe(process.stderr)
const { exitCode, timedOut } = await proc.wait()
proc.dispose()
```